**Code review: a Python handler for Compliance API remote sessions**

This function processes one parsed entry from the remote session list, which returns metadata for Claude Enterprise sessions such as cloud Cowork and Claude Tag conversations.

```python
def summarize(session):
    if session["status"] not in ("active", "archived"):
        raise ValueError("unknown status")
    if session["agent_id"]:
        person = session["started_by_user"]
        assert person is not None
    else:
        person = session["user"]["email_address"].lower()
    return session["id"], person
```

**The status check is too narrow.** The statuses are `pending`, `active`, `paused`, `archived` and `failed`, so three valid ones raise an error. Widening the tuple is not enough, because new statuses and product surfaces will ship. Pass unrecognized `status` and `product_surface` values through, and ignore unexpected fields. Treat `pending` specially: the session is being provisioned, and its messages endpoint answers 404 until that finishes. No branch is needed for deleted sessions, which the list never returns.

**The ownership branch is sound.** A session belongs to a user or an agent, never both. An agent-owned one, such as a Claude Tag session started by a Slack mention, has a `cagt_` ID in `agent_id` and `null` in `user`.

**The assertion can fail.** `started_by_user` is filled only when the starting human is recorded, and it can be `null` on a Claude Tag session.

**The email can be `null`.** That happens once the owner is no longer a member of an organization the key can read.

```python
def summarize(session):
    return {
        "id": session["id"],
        "status": session["status"],
        "product_surface": session["product_surface"],
        "user": session["user"],
        "agent_id": session["agent_id"],
        "started_by_user": session["started_by_user"],
    }
```